A vendor has issued Daniel a fresh API token, and his first instinct is to cancel the old one immediately. His newsroom's tools team keeps that token behind a secret reference on Claude Code's self-hosted Agent Proxy, where claude.ai stores only an id such as `secret:example-api-token` and the proxy stores the value.

Rotation has an order. First he stores the new value the same way as at setup, on a VM with the token script or in Kubernetes with a Secret. Next he makes sure the proxy uses it: a `file:` value needs no restart (though in a pod the file changes after a delay), an `env:` value needs a restart, and a cloud secret manager value needs 5 minutes. He then repeats the session test, a `curl` request from a new runner session that should print 200. Only after that does he revoke the old token, and he tests once more.